A front-end developer who volunteers for a community choir is adding clickable buttons under the rehearsal announcements that their Zoom chat assistant posts. She is unsure what each button definition needs.

The sample Team Chat bot in the Zoom plugin (Anthropic's knowledge-work-plugins repository) places buttons in an `actions` element, and every button has three properties: `text`, `value` and `style`. The "Join Meeting" button uses the value `join_${meetingData.id}` with style `Primary`. The "Share Link" button uses `share_${meetingData.id}` with style `Default`.

```javascript
{
  type: 'actions',
  items: [
    { text: 'Join Meeting', value: `join_${meetingData.id}`, style: 'Primary' },
    { text: 'Share Link', value: `share_${meetingData.id}`, style: 'Default' }
  ]
}
```

In both values, `meetingData.id` is the ID from the response returned when the meeting was created, so each value combines an action prefix, `join_` or `share_`, with the specific meeting.